Reviewing the workflow of a Claude plugin marketplace, a build engineer notices that nobody has specified which release of the Claude command-line tool the validation uses. She asks whether leaving it blank is acceptable.

It is not. The `validate-plugins` action in anthropics/claude-plugins-community installs `@anthropic-ai/claude-code` fresh on every run and relies on its `claude plugin validate` command as the canonical correctness check. The `claude-cli-version` input selects the version, and the action's README states the rule in bold: "Consumers MUST pin a version". The default, `latest`, is only a fallback.

Her fix has two parts. She sets `claude-cli-version` to a specific version under the step's `with:` block, and she lets renovate or dependabot bump it. This pin is separate from the commit SHA that pins the action itself in `uses:`.